**I've run plenty of root-cause investigations where two explanations fit the evidence equally well. My understanding is that the inspection-to-capa skill in Claude for Manufacturing reports both instead of picking one. Is that correct?**

Yes. When two candidate causes are supported equally, the `inspection-to-capa` skill in Anthropic's Claude for Manufacturing plugin tells Claude to present both. In the skill's words, "A stated tie is a real finding, and it names the test that would settle it." This fits how step 5 of the chain works in general: candidates are ranked causal chains with supporting and contradicting evidence on each link, plus the cheapest test that would confirm or kill each one. The skill rules out a single confident verdict because a confident wrong root cause closes the investigation and the fix fails.